**Q: I assumed every worker in the Meeting Prep Agent managed-agent template can reach the CRM and CapIQ, since both URLs are set at deploy time. Is that how it works?**

No. In the Meeting Prep Agent template in Anthropic's anthropics/financial-services repository, only one of the three tiers has connectors, and that tier is `profiler`. Its connectors are CRM and CapIQ (read-only), and its tools are `Read` and `Grep`. The `profiler` tier does not touch untrusted documents, which in this template means client-provided documents and inbound emails. The other two tiers have no connectors at all: `news-reader`, which handles the untrusted documents, and `pack-writer`, which produces the briefing pack. The tier with CRM and CapIQ access is therefore separate from the tier that reads untrusted content.